Ingrid has just received a Windows laptop with an ARM processor and wonders whether Claude Code has a build made for that chip. She also has an old wrapper script that starts Claude Code, and she once asked Claude to run that script from within a session, which meant starting the tool inside itself.

Claude Code 2.1.41 (February 13, 2026) addressed both points. It added native binary support for Windows ARM64, identified as `win32-arm64`, which matches her new laptop. The same release added a guard against launching Claude Code inside another Claude Code session. From 2.1.41, her wrapper script met that guard when it was run from within a session, so she starts it from an ordinary terminal instead. The command `claude --version` shows which release the laptop has.